Fable limit resets, which give back usage spent on Fable models, are the Claude Fable 5.2 launch offer (starting November 9, 2026) for Max plans, Ultra plans, premium seats on Team plans, and premium seats on legacy seat-based Enterprise plans. HIPAA-ready Enterprise plans are excluded. The number granted depends on how long the account has been a paid subscriber: less than six months earns one reset, six to 12 months earns two, and more than 12 months earns three. Paid billing must have been in place before November 9, 2026 at 10:00 am PT.